**The init message and MCP server status (Claude Agent SDK)**

The init message is the `system` message with subtype `init` that Claude Code sends in a Claude Agent SDK session. It includes a status for every Model Context Protocol (MCP) server, and each status is accurate as of the moment the message is sent. A server that is still connecting when the first turn starts appears as `pending`. That server continues connecting in the background, and Claude can use its tools once the connection completes.